**Where do I add plugins in Claude Cowork, and which should I start with?**

Go to Customize → Plugins in Claude Cowork and install from there.

For a first choice, the Claude Academy course "Introduction to Claude Cowork" recommends the plugin that is closest to your role. Once it's installed, run it against this week's version of your work, meaning the actual tasks that you have in front of you now. The whole exercise has three steps:

1. Open Customize → Plugins.
2. Install the plugin nearest to the job you do.
3. Use it on your current week's work.

The course presents this as one of several exercises and asks you to pick just one for the week.